A project coordinator at a construction company is about to invite an outside surveyor into a Slack channel as a guest. Claude is active in that channel, and the coordinator asks which setting covers its conduct while the visitor is there.

The setting is `settings.guest_policy`. For a Slack channel set up for Claude Tag, it says what Claude does in the channel while a Slack guest is in it. The nearest settings level that sets it decides, so the policy may come from the channel or from a level above.

In the `anthropic_beta_claude_tag_slack_channel` data source of the Anthropic Terraform provider (public beta), `guest_policy` is a read-only set of attributes with three nested options: `allow`, `channel_only` and `restrict`.

```hcl
output "guest_policy" {
  value = data.anthropic_beta_claude_tag_slack_channel.site.settings.guest_policy
}
```

This output reads the policy from a data source block named `site`.